When members see no "Log in" option in the Claude add-in, one possible cause is a manifest that was made for a third-party platform, which can hide it. An admin moving to console sign-in replaces any such manifest regardless of deployment method. The fallback method is a manifest file per app (Excel, PowerPoint, Word, or Outlook), and Outlook additionally requires Microsoft Graph admin consent. Where possible, Claude for Microsoft 365 is deployed from Microsoft AppSource.